**My agent keeps failing and I can't tell why. I'd also like to score its outputs my own way. Does the MLflow Skills plugin help with either of those?**

It addresses both. For the failures, the MLflow Skills plugin for Claude Code includes trace analysis and debugging, whose purpose is to find the root cause of an agent failure. A prompt such as "analyze this trace — why did it fail?" is one way to ask for it. For scoring, the plugin offers structured agent evaluation with custom scorers as well as built-in ones, so you are not limited to the built-in set. A request like "evaluate my agent's response quality" starts an evaluation.